**Q: My MCP client already hosts its metadata JSON at an HTTPS URL. Can I assume every authorization server will accept that URL as the client ID?**

No, check first. Under the Model Context Protocol (MCP) specification, revision `2026-07-28`, an MCP client SHOULD look in the OAuth Authorization Server metadata for `client_id_metadata_document_supported`. That property is how the server signals that it supports Client ID Metadata Documents, the mechanism in which an HTTPS URL serves as the client ID.

When the capability is unavailable, your client MAY fall back to one of two alternatives. Pre-registration uses static client credentials for that authorization server. Dynamic Client Registration obtains a client ID without user interaction, but it is deprecated as of protocol version `2026-07-28` and remains for backwards compatibility.